**What's the `%5B%5D` in the subagent streaming URL a teammate sent me, and what does that query turn on?**

It is `[]` in URL encoding. The parameter is `event_deltas[]`, and it opts a Claude Managed Agents (beta) stream in to live previews, meaning text delivered while the model generates it. The session-level stream accepts it, and so does each thread's stream in a multiagent session. For one subagent, where `{sid}` is the session id and `{tid}` the thread id, the request is:

```
GET /v1/sessions/{sid}/threads/{tid}/stream?event_deltas%5B%5D=agent.message
```

Only plain assistant text is previewed. The subagent's reply to its coordinator travels as `agent.thread_message_sent` and never gets a preview, so a worker that only reports back streams no deltas on this URL.